Stripping auth headers from recorded traffic was easy for the builder of a calendar-scheduling assistant on Claude Mythos 5.2. One secret remains inside the JSON itself: the `authorization_token` for the MCP server that provides the calendar tools. Can it be blanked out before replay?

It should stay. `drop_block_probe.py`, the probe that replays captured requests against the Claude API, sends that token just as the application originally did. The reason lies in preserved thinking, the check that matches each `thinking` block's `signature` to the system prompt, tools and messages that produced it: the MCP connector's tools are among the things compared. Since the token ends up in the capture files, the safe procedure is to record the conversations with a test-scoped token and rotate that token afterwards.